**Confidence plugin for Claude Code**

Confidence is a plugin listed in the Claude plugin marketplace. It gives Claude Code access to Spotify Confidence, a platform for feature flags, experiments and A/B testing, along with tools for migrating flags from other platforms. The listing summarizes it as a way to "Access Confidence feature flags, experiments, and migration tools directly from Claude Code." With the plugin, a developer manages Spotify Confidence flags, experiments and A/B tests from the editor.